**`GetBreakoutRoomsInfoList()` (Zoom Windows Meeting SDK)**

`GetBreakoutRoomsInfoList()` is a method of `IMeetingBreakoutRoomsController` that lists a Zoom meeting's breakout rooms as an `IList<IBreakoutRoomsInfo*>`. Each item gives its name through `GetBreakoutRoomName()` and its ID through `GetBID()`. The Zoom plugin's breakout rooms reference also shows the same controller joining a room with `JoinBreakoutRoom(L"room-id")` and leaving with `LeaveBreakoutRoom()`.

```cpp
IList<IBreakoutRoomsInfo*>* pRoomList = pController->GetBreakoutRoomsInfoList();
for (int i = 0; i < pRoomList->GetItemCount(); ++i) {
    IBreakoutRoomsInfo* pRoom = pRoomList->GetItem(i);
    wprintf(L"Room: %s (ID: %s)\n", 
            pRoom->GetBreakoutRoomName(), 
            pRoom->GetBID());
}
```